**Security won't approve a closed-source tool. Does Anthropic ship an inspectable verifier for Access Transparency logs?**

Yes. `axt-verify` is Anthropic's verifier for the Access Transparency transparency log, it is open source, and it lives at https://github.com/anthropics/axt-verify. The log is an append-only, signed record of your organization's Access Transparency events, and verifying it shows that no event was removed or altered after it was committed.

The tool needs `ANTHROPIC_COMPLIANCE_ACCESS_KEY` set, and it exits with status `2` if that is missing. The log is in beta, so its endpoints and response shapes can change. You also need an `axt-verify` release that rebuilds the newest leaf version your log writes, where a leaf is the log's entry for one event. An older release reports failed inclusion proofs for events whose leaf version it does not rebuild.